`anthropic.Anthropic()`, called with no arguments in the Anthropic Python SDK, picks up Workload Identity Federation (WIF) settings from a GitHub Actions job's environment. WIF exchanges GitHub's OIDC token for a short-lived Anthropic access token, so the script contains no credentials. The job runs `pip install anthropic` first and then the script.

```python
import anthropic

client = anthropic.Anthropic()

message = client.messages.create(
    model="claude-opus-5-6",
    max_tokens=1024,
    messages=[{"role": "user", "content": "Hello, Claude"}],
)
print(next(block.text for block in message.content if block.type == "text"))
```